A store operations manager at a retail chain notices that most shoppers on the company's website never open the little help window in the corner, and she wonders who builds that kind of assistant and whether the vendor does anything beyond it. One such vendor is Netomi, a medium-sized software company in North America that builds the AI large enterprises use to help their customers online. Netomi uses the Claude Platform. For years, its work meant the chat assistant on an airline's or a retailer's website. That assistant reaches only a small share of the people who visit, which matches what the manager sees on her own site. Netomi's newer product, ADX Studio, is aimed at the whole website rather than the chat window.